# Worked example: finding every Claude Tag session that holds one thread

An administrator on the Enterprise plan has the Compliance API enabled and wants to delete the Claude Tag sessions for one Slack thread, using the API's beta delete endpoint. A session is Claude's stored record of work in a thread, channel or direct message. The thread starts at this link:

`https://example.slack.com/archives/C0456EFGH/p1700000000000100`

**Converting the link.** `C0456EFGH` is the `channel_id`. The digits after `p` are `1700000000000100`, and a period placed ahead of the final six makes the `thread_id` `1700000000.000100`. Had she copied a link to a reply, she would have read the `thread_id` from its `thread_ts` parameter.

**Searching the list of remote sessions.** She compares each session's `slack` field with those values and finds three candidates:

| Session | `channel_id` | `thread_id` | State |
| :- | :- | :- | :- |
| First | `C0456EFGH` | `1700000000.000100` | Archived |
| Second | `C0456EFGH` | `1700000000.000100` | Not archived |
| Third | `C0456EFGH` | `null` | Not archived |

Two sessions name the thread, which can happen after someone sends `@Claude !restart`. Both go on her list by `id`, the archived one included.

**Deciding about the third.** A `null` value for `thread_id` marks a session that belongs to the whole channel (or to a whole direct message). Such a session can hold messages from the channel's threads and reply in them without naming any thread. Removing this thread's messages from it means deleting the session, which also deletes its work in every other thread.

**Ordering the steps.** Session deletion leaves Slack's messages and files alone. A later mention of Claude in the thread starts a new session that rereads the thread, along with Claude's earlier replies. She therefore deletes in Slack any message that should stay out of the new transcript, and she does so first.